**Companion spreadsheets for sales reports in Claude.ai**

A companion spreadsheet is an extra file that a Claude.ai user can request alongside a sales report document. It contains editable charts and visualizations, and those visuals refer to the data in the report document. For example, a user who has asked Claude for a Q4 report from HubSpot data can also ask for a spreadsheet with editable charts of the same Q4 figures.